**Why large tool libraries call for search**

In Claude tool use, an application describes each tool with a definition and sends those definitions to the model so that it can choose among them. The simplest arrangement sends every definition at the start. The Claude Cookbook recipe "Tool search with embeddings", published November 24, 2025, explains where that arrangement breaks down and how semantic embeddings allow dynamic tool discovery in Claude applications with thousands of tools. Its examples are written in Python and use the model `claude-sonnet-5-5`.

The recipe names several costs of front-loading. The definitions take up the context window, they raise latency and cost, and they make it harder for Claude to pick out the right tool. Past roughly 100 tools, the recipe considers the approach impractical.

Semantic tool search changes how tools are offered. Tools become discoverable resources, found when a task needs them. In place of hundreds of definitions, the developer gives Claude one tool, named `tool_search`, which returns the relevant capabilities on demand. The recipe puts the reduction in context usage at 90% or more, and the same change is what lets an application grow to thousands of tools.

Two properties describe how the recipe builds this search. It is client-side, meaning that the developer implements it in the application's own code. It is also semantic, because embeddings (numeric vectors that represent the meaning of text) are used to find the tools that fit the context of the current task. The set of tools that surfaces is therefore dynamic. It follows from what Claude is working on at that moment, and not from a fixed list supplied at the outset.